**Troubleshooting: Claude Code is in use, but the productivity gains have stalled**

**Symptom.** Your organization has adopted Claude Code, yet the expected gains do not show up in delivery. AI-written code waits on reviews and approvals.

**Likely cause.** The process around the code has stayed the same. Many engineering teams retain their existing approval gates, reviews, handoffs, and policies after adopting agentic coding solutions like Claude Code, and this stalls the productivity those solutions bring.

**How to confirm it.** Check whether your approval gates, reviews, and handoffs still run at human speed. If they do, and you are an engineering, platform, or security lead, you are the reader for whom Claude Academy built "The AI-native SDLC playbook." SDLC stands for software development lifecycle.

**What the playbook does about review.** Claude reviews every pull request. This does not remove people from review altogether. Some code is still examined by hand, and the course explains which code that is.

**What the playbook does about approval.** Human sign-off remains for actions such as a release. The mechanism is a hook, which holds the action until a person approves it.

**A misreading to avoid.** An AI-native lifecycle, as the playbook describes it, does not hand all review and approval to Claude. People keep two jobs described above: reviewing certain code by hand, and approving the actions that hooks hold.